A developer at a bicycle rental company gave her agent a tool of her own that checks stock at each depot. The agent has asked for a lookup and her code has run it. Now the answer has to go back, tied to the right request.

Managed Agents (beta) on the Claude API uses the `user.custom_tool_result` event for the result of a custom tool execution. Its `custom_tool_use_id`, 1 to 128 characters, is the id of the matching `agent.custom_tool_use` event. The event goes to `POST /v1/sessions/{session_id}/events`, and the stock figures go in its optional `content` array:

```json
{
  "events": [
    {
      "type": "user.custom_tool_result",
      "custom_tool_use_id": "<id of the agent.custom_tool_use event>"
    }
  ]
}
```

She reads the id directly from `agent.custom_tool_use`. A `session.status_idle` event's `stop_reason.event_ids` can list it too, but that event can come much later, or never.